**Q: Which Helm keys override the images in a Claude Enterprise MCP tunnel? I rebuilt them for a forward proxy, and I want to be sure the cluster runs mine.**

Each image has its own key in `values.yaml`. `gateway.image` is for `tunnel-gateway`, and `tunnel.client.image` is for `tunnel-client`. Under the key of each image that you built, set `repository` and `digest`, reusing the existing `gateway` and `tunnel` keys:

```yaml
gateway:
  image:
    repository: <gateway-repository>
    digest: <gateway-digest>
tunnel:
  client:
    image:
      repository: <client-repository>
      digest: <client-digest>
```

List a pull Secret under `imagePullSecrets`, and create that Secret before you deploy. To confirm the override worked, render the chart and check that the images carry your digests.